RileyBot, a learning assistant for K-12 students, did not start on Claude. At launch it used one of OpenAI's GPT models, but according to Anthropic's case study the team soon discovered insufficient safety measures for younger students. It then found a compliant solution in Claude. The case study gives two reasons Claude stood out: its robust safety focus, and Anthropic's willingness to engage on educational use cases.